**Extending the security audit in the Claude Code Security Reviewer Action**

The Claude Code Security Reviewer is a GitHub Action, published as `anthropics/claude-code-security-review`, that uses Claude to analyze code changes for security vulnerabilities. Its audit is organized around categories, each one a group of related weaknesses. Five categories come with the default scan: Input Validation (SQL injection, command injection, XXE and similar), Authentication & Authorization, Crypto & Secrets Management, Injection & Code Execution, and Data Exposure.

A general list cannot anticipate every organization. The action's documentation names four origins of more specific concerns. One is the technology stack, such as GraphQL, gRPC or a particular cloud provider. Another is compliance requirements such as GDPR, HIPAA and PCI DSS. A third is industry-specific vulnerabilities, as in financial services or healthcare. The last is an organization's custom frameworks and libraries.

For these cases the action offers an input named `custom-security-scan-instructions`, which adds organization-specific vulnerability categories to those that Claude checks. The mechanism is additive. The custom text is appended to the security audit prompt after Data Exposure, so every default category is still checked and the custom ones extend the scan without replacing any part of it. The documentation accordingly asks that custom categories complement the five defaults and not repeat them.

The repository's README recommends using the Claude Security plugin's GitHub Action instead of this action.